**16 pairs, 64-character keys, 512-character values**

Sixteen is the largest number of developer-defined key-value pairs that one Claude API memory store can hold. A key cannot be empty and cannot exceed 64 characters, while a value can run to 512 characters and no further. These bounds apply to the optional pairs sent to the beta Create a Memory Store endpoint, which makes a named container for agent memories. The field they govern is `metadata`.